Sixty days is the window for material company news in an S&P Global earnings preview. Any event that could affect the upcoming earnings print or forward guidance qualifies, with M&A, product launches, executive changes, regulatory actions, partnerships, legal developments and tariffs named as cases. For every such item Claude is told to note a date, a headline and the potential earnings impact. The news comes from the Kensho search "[TICKER] [company name] recent news developments", which the `earnings-preview-single` skill in the S&P Global plugin (anthropics/financial-services repository) makes mandatory.